# True or false: five claims about promptable offerings and EFS eligibility

These claims concern products on Claude Platform that give a builder's own customers (end customers) Enterprise Frontier Safeguards (EFS). An offering is promptable when both its instructions and its output are open-ended, and non-promptable when it reliably limits at least one of them.

**1. "A coding assistant is promptable."**
True. It is a typical case: people request anything in their own words and get back the code Claude writes.

**2. "Adding a strict system prompt to that coding assistant makes it non-promptable."**
False. End customers who type their own requests are giving open-ended instructions even when the product adds a system prompt. A restriction earns the non-promptable classification only if the product enforces it, which is the job of guardrails.

**3. "With EFS, the coding assistant can accept any end customer."**
False. A promptable offering serves only end customers who are eligible for EFS, and each must be eligible when first served with EFS.

**4. "Ineligible end customers are shut out of a promptable offering entirely."**
False. They can be served with standard data retention and human review.

**5. "Nobody needs to be eligible in a non-promptable offering."**
False, though the rule is narrower. With EFS on Claude Platform, an offering whose guardrails enforce its limits can serve all of its end customers. Eligibility still applies to those who store their own safety data and review their own Safety Cases. For EFS on a cloud platform, including Claude Platform on AWS, start from the requirements for each kind of offering.